Unfinished reasoning isn't automatically grounds for rejection by the Claude API. Picture a response that stopped mid-thought and is then resent with a `user` message after it: the request is accepted. Resending with nothing after the reasoning has the opposite result, because any request that ends on a thinking block fails with a 400 error. The acceptance covers thinking blocks whose truncation was caused by `max_tokens`.